Tasting notes pile up as a coffee roaster's blending agent works, and the developer keeps them in a memory store. Planning to run the agent's tools on the roastery's own machine, he assumes the notes will change location and exist only locally.

Neither assumption holds in Claude Managed Agents (beta). The path is `/mnt/memory/` under both environment types. Anthropic mounts memory stores there in a cloud environment. In a self-hosted sandbox, they are downloaded to that path and synced by the worker, the program he runs to execute tool calls. Memory stores and skills reach Anthropic either way, so self-hosting the sandbox doesn't confine them to the roastery.

One platform limit applies: on Claude Platform on AWS and Claude Models on Google Cloud (Anthropic managed), only sessions in a cloud environment can use memory stores.